**A missing field that opened the network**

During code review for a sheet-music converter, a teammate spots that the sandbox setup says nothing about internet access. The author replies that leaving it blank must mean closed, since the web form he tried earlier began fully locked down.

In Claude Managed Agents (beta, header `managed-agents-2026-04-01`), the two routes start from opposite defaults. The Claude Console form for creating an environment, the definition of an agent's sandbox, begins with **Limited** selected and nothing else allowed. An API create request without `networking` gets `unrestricted`, meaning full outbound access except for a general safety blocklist. API requests should therefore always state `networking`. This Python SDK call matches the form's starting point:

```python
environment = client.beta.environments.create(
    name="score-converter",
    config={
        "type": "cloud",
        "networking": {"type": "limited"},
    },
)
```